**Annotated Python: small lines that guard a text editor tool backend**

Applications run the file commands of Claude's text editor tool (`str_replace_based_edit_tool`, type `text_editor_20250728` for Claude 4 and later models) in their own environment. The three Python fragments below cover the moments before, during and after an edit.

*Before the edit*, inside `backup_file(file_path, backup_dir)`:

```python
backup_name = f"{uuid.uuid4()}-{os.path.basename(file_path)}"
if os.path.exists(file_path):
    return shutil.copy(file_path, os.path.join(backup_dir, backup_name))
return None
```

The first line joins a UUID to the base file name, so the backup's name is unique. `shutil.copy` puts the copy in `backup_dir`, which should sit outside the directories Claude can edit. A return value of `None` means the file didn't exist.

*During the edit*, when a `str_replace` command (old text swapped for new text) saves its result:

```python
with open(file_path, "w", encoding="utf-8", errors="replace") as f:
    f.write(new_content)
```

The argument to notice is `errors="replace"`, which makes invalid Unicode land in the file as `?`. It is there because an error raised in the middle of this write would leave the file empty.

*After the edit*, inside `verify_changes(file_path)`:

```python
try:
    if file_path.endswith(".py"):
        with open(file_path, "rb") as f:
            ast.parse(f.read(), file_path)
        return "Syntax check passed"
    return "No checks defined for this file type"
except (OSError, SyntaxError, ValueError) as e:
    return f"Verification failed: {e}"
```

Only paths ending in `.py` are examined; they are read in `"rb"` mode and passed to `ast.parse` to look for syntax errors. Other file types receive the no-checks message. The three caught exception types become a returned failure string.